**Worked Example: How a Ticket Queue Fills the Context Window**

The Claude Cookbook's November 24, 2025 recipe on automatic context compaction builds a customer service agent with the Anthropic Python SDK and `claude-sonnet-4-6`. Compaction means compressing conversation history when token usage gets too high, and this agent shows why it is needed.

**The tools.** Seven functions process a queue of support tickets:

- `get_next_ticket()` retrieves the next unprocessed ticket.
- `classify_ticket(ticket_id, category)` labels it billing, technical, account, product or shipping.
- `search_knowledge_base(query)` finds relevant help articles and solutions.
- `set_priority(ticket_id, priority)` assigns low, medium, high or urgent.
- `route_to_team(ticket_id, team)` sends it to the appropriate support team.
- `draft_response(ticket_id, response_text)` creates the customer-facing reply.
- `mark_complete(ticket_id)` finalizes the ticket.

**A queue of 5 with no compaction.** Each ticket requires 7 tool calls, and 5 × 7 = 35, so the agent on `claude-sonnet-4-6` makes 35 or more calls. Every result stays in the conversation history. When the agent reaches ticket #5, its context still contains the complete details of the 4 tickets that came before.

**A queue of 20-30.** The same pattern continues at a larger scale. Each classification, each knowledge base search and each drafted response adds a tool result to the history, and token usage grows linearly as tickets are handled in sequence.

**What the numbers illustrate.** Tool-heavy workflows like this one, along with long conversations, consume the context window fast, which is why long-running agentic tasks often hit context limits. Keeping the context managed also helps the agent avoid context rot and degraded performance.